A developer is writing a Python script that turns recipe photos' captions into shopping lists with Claude. She has pasted her secret directly into the file and wants it out of there before sharing the code.

That secret is a Developer API key, created in the Claude Console and sent with each request. It doesn't need to appear in the script. Both the Claude SDK and the CLI look for it in the `ANTHROPIC_API_KEY` environment variable, so once she sets that variable, a Python client built with no arguments finds the key on its own. When the script later moves to a server that keeps credentials in a secrets manager, she can load the value there and hand it over through `api_key`.

```python
client = Anthropic()  # reads ANTHROPIC_API_KEY
# Or pass a key that you load from a secrets manager:
# client = Anthropic(api_key=key_from_your_secrets_manager)
```